Clio, Anthropic's system for privacy-preserving usage analysis, anonymizes and aggregates information automatically when Anthropic runs it for research or to analyze product usage in aggregate. It extracts only general patterns and trends and omits private or sensitive details. This behavior is described for those two purposes. The different version of Clio that Anthropic uses to improve its safety systems gives results that can be linked back to individual accounts.